**Q: We've always compressed long chats by swapping old turns for a summary. Harmless, isn't it? The recent messages stay intact.**

It isn't harmless on Claude models with preserved thinking. Summarizing earlier turns in place invalidates every thinking block that comes after the change, even though you left those recent messages alone, and the Claude API request can get a 400 error.

Two other changes have the same effect on these models: editing an earlier message, and rebuilding the system prompt or the tools. Any one of the three is enough to invalidate all later thinking blocks. Keep the history append-only, adding each assistant turn as the API returned it, and turn to server-side context management and mid-conversation system messages in place of those rewrites.